**Q: After several rounds of edits, I worry that our agreement has references to the wrong clauses, skipped numbers, and a party named two ways. Can Claude catch that kind of thing in Word?**

Those checks fall under document QA and consistency, one of the example use cases for Claude for Word, the add-in that brings Claude into Microsoft Word. Three prompts cover your concerns:

- "Flag inconsistent defined terms and broken cross-references."
- "Check the numbering scheme for gaps."
- "Is the same party referred to by different names anywhere in this document?"

Claude reads the document you have open, including its text, footnotes, tables, and bookmarks. The add-in is not recommended for final client deliverables without human review, or for litigation filings and audit-critical documents without verification.